**Exercise: find four mistakes in these MCP tunnel forward proxy settings**

Both excerpts come from Claude Enterprise MCP tunnel installs that use an HTTP forward proxy. The first is a Helm `values.yaml` for a new install whose two MCP servers are `docs-mcp` in the `docs` namespace and a second server in the release's own namespace.

```yaml
setup:
  extraEnv:
    - {name: HTTPS_PROXY, value: "http://svc:secret@proxy.example.corp:3128"}
tunnel:
  client:
    extraEnv:
      - {name: HTTPS_PROXY, value: "http://svc:secret@proxy.example.corp:3128"}
networkPolicy:
  egress:
    enabled: true
    anthropic: {port: 3128, cidrs: [10.20.0.15/32]}
    mcpServers:
      - {labels: {app: docs-mcp}, namespace: docs, port: 8080}
```

The second is the only proxy configuration in a `docker-compose.yaml` that still has its `setup` service.

```yaml
tunnel-client:
  environment:
    HTTPS_PROXY: http://proxy.example.corp:3128
    HTTP_PROXY: http://proxy.example.corp:3128
```

**Answers**

1. *Credentials in the Helm address.* Both locations, `setup.extraEnv` and `tunnel.client.extraEnv`, are right, but the pod spec and the Helm history would store `svc:secret`. Remove it, and prefer a proxy rule that admits the stack without credentials.
2. *A missing MCP server.* The chart's egress policy has a default rule that allows pods in the release's namespace, and the first `mcpServers` entry ends it. The second server needs an entry too, written with `labels`, `namespace` and `port`, or with `cidr` and `port`. A release that doesn't use the policy omits `networkPolicy`.
3. *`HTTP_PROXY` is set.* Delete it. No `NO_PROXY` is needed either, since only connections to Anthropic use the forward proxy, and traffic such as image pulls needs a separate path.
4. *`setup` has no address.* Add an `environment` key to that service with the same `HTTPS_PROXY` line. It can be skipped only if the service was deleted to use your own server certificate.